Telling Claude in a Slack channel to remember a preference can change the way it responds there, but it won't give Claude another repository or a different credential. Claude Tag separates the two concerns. Credentials and repositories belong to bundle configuration, which channel members can't change. Response behavior is something members can influence, and the feature they use for it is channel memory, which anyone in the channel can write.